The workspace ID is the setting that routes Claude Platform on AWS requests to your Claude workspace. Claude Platform on AWS is the Anthropic-operated way to reach Claude with AWS IAM access control and AWS Marketplace billing. The ID is required and has no default. A client reads it from `ANTHROPIC_AWS_WORKSPACE_ID` or receives it as a constructor argument, which Ruby names `workspace_id`:

```ruby
client = Anthropic::AWSClient.new(aws_region: "...", workspace_id: "...")
```